**Q: An engineer at one of our customers tried to link their Claude organization to our product and couldn't approve it. Can't any member do that?**

Not every member can. For Linked billing, the Claude Platform OAuth (beta) feature that bills Claude usage in your product to the customer's own organization, approval is limited to two roles: Admin and Billing. The role has to be held in the customer's Claude organization, the one being linked. A person who has neither role is unable to approve your OAuth app.

The first thing to check is which role that engineer holds. If it is neither of the two, ask the customer to have someone with the Admin or Billing role go through the linking flow and approve your app on `auth.claude.com`.